**How do I tell browser calls apart from my own tools' calls?**

*My router looks for `name == "browser"` and never matches, even though Claude is clearly trying to browse.*

Match on `toolset_name` instead. With the Claude API's browser use tool (`browser_toolset_20260801`), each call is a `tool_use` block carrying `"toolset_name": "browser"`. Its `name` is the member tool, meaning the individual action Claude wants, such as `navigate`, `read_page`, `left_click`, `type` or `screenshot`. The `input` field holds only that member's parameters. Route the block to your browser executor when `toolset_name` is `"browser"`, pick the handler from `name`, and pass `input` to it. Expect several of these blocks in one turn, and echo `"toolset_name": "browser"` on each `tool_result` you send back.